Read-only work comes first when a team turns on Anthropic's oncall-kit. The handoff leads, followed by the morning sitrep if the team chose it; both are read-only. Alert investigation, which posts diagnoses, is third, and the opt-in, event-gated weather routine is last, included only if chosen during the interview. Claude builds these routine messages from `templates/routines.md`, supplying actual channel names, cadences and `STACK.md` bindings, as directed by Phase 4 (Install) of the `oncall-setup` skill.